**`subagent_type` matching in Claude Code's Agent tool**

`subagent_type` is a value taken by the Agent tool in Claude Code. Version 2.1.140, released May 12, 2026, improved how it was matched: differences in letter case and in separators were accepted. With that change, the value `"Code Reviewer"` resolved to `code-reviewer`, despite the capital letters and the space in place of the hyphen.